A shop owner in South Korea disagreed with how his entries in a Claude referral drawing had been handled in June 2025. He assumed that he could bring the matter to a court near his home, under local law.

The Official Rules of the Claude 4 Invite Sweepstakes, which Anthropic ran from May 22 to June 4, 2025, point elsewhere. They are governed by, and interpreted under, the laws of the State of California, without giving effect to conflict of law principles. Any dispute arising out of or relating to them is resolved exclusively in the state or federal courts located in San Francisco, California, and both the entrant and Anthropic submit to the personal and exclusive jurisdiction of those courts. The rules also state that by accessing Anthropic's Services, a person waives claims that may arise under the laws of other jurisdictions.